Moving a sensitive vault of credentials into its own workspace looks like isolation, but on Claude Models on Google Cloud (Anthropic managed) it falls short. Say a support bot built on Claude Managed Agents (beta) runs in workspace A, and a more trusted vault sits in workspace B of the same Google Cloud project. The access granted for the support bot applies to workspace B as well. A separate project for the vault is the fix. The cause is the scope of a Google Cloud IAM role, which takes in every workspace of the project.